**Q: So an agent made with launch-your-agent simply can't send email?**

That overstates it, and the skill specifically tells Claude not to leave it at "it can't email". The rule in Q4 ("Outputs") of the launch-your-agent interview covers v0, the first version of a Claude Managed Agents build: v0 never sends, posts, merges or deletes in external systems. Drafting is the deliverable, and the send button stays with a human, or behind the `always_ask` permission gate, until the founder trusts the agent. Claude is told to state the actual guardrail, which the guide words as "the agent drafts; sending is wired later through a connector with an ask-before-send gate".